**Both switches on, and still no search results**

A board-game rules assistant talks to its catalog through an MCP server, a tool server configured on the agent, and installs libraries without trouble. Asked to find a publisher's errata online, the agent gets no results and no pages. Its Python configuration for Claude Managed Agents (beta) reads:

```python
environment = client.beta.environments.create(
    name="rules-assistant",
    config={
        "type": "cloud",
        "networking": {
            "type": "limited",
            "allow_mcp_servers": True,
            "allow_package_managers": True,
        },
    },
)
```

The missing piece is `allowed_hosts`. With `limited` networking, that list also applies to the `web_search` and `web_fetch` tools, and when it contains no hosts, no call to either tool returns a page or a search result. `allow_package_managers` and `allow_mcp_servers` add no hosts for these two tools, even when `true`. The developer needs to list the publishers' hosts in `allowed_hosts`, knowing that those hosts also become reachable from the sandbox.